Claude Science is Anthropic's product for scientific research. On December 15, 2026, Anthropic announced that it was moving from a standalone app into Claude on web and desktop, and that its core features were coming along with it. The practical result is that researchers can use Claude Science alongside the other projects and tools they already keep in Claude.